"Measured and decided" is the label that a Claude API preserved-thinking migration report gives to conversation edit shapes with no append-only form. Append-only means leaving already-sent content unchanged, which keeps `thinking` blocks valid on models such as Claude Fable 5.2. For each such cause, the report records what was measured, the cost of keeping the edit, and the setting chosen: `"error"`, which fails the request, or `"drop_block"`, which loses the reasoning after the edit point and keeps serving.